**The Zoom Plugin's Lifecycle for a macOS Video SDK App**

Anthropic's knowledge-work-plugins repository on GitHub contains a partner-built Claude plugin called the Zoom plugin, which helps with planning, building and debugging Zoom integrations. One of its skills is video-sdk, and within that skill a page titled "macOS Lifecycle Workflow" sets out the order in which a Zoom Video SDK app on macOS does its work. The file is at `partner-built/zoom-plugin/skills/video-sdk/macos/concepts/lifecycle-workflow.md`.

The page describes the lifecycle as a flowchart in which each stage leads to the next. There are eight stages, labeled in this order:

1. Fetch token
2. Initialize SDK
3. Attach delegates
4. Join session
5. Start camera/mic/share
6. Process participant and media events
7. Leave session
8. Cleanup windows and SDK resources

Three of these stages happen before the app is in a session at all. The earliest is the token: the page's written operational sequence opens with "Request token from backend," so the app obtains its token from the backend before it initializes the SDK. Initialization follows, and then the delegates, the part of the app through which SDK events arrive, are attached.

The middle of the flowchart covers the live session, from joining through starting the camera, microphone or share and processing events about participants and media. The final two stages close the session and then clean up both the app's windows and the resources held by the SDK.